**Steps and Calls Compared: The Zoom Plugin's Flutter Video SDK Lifecycle**

The Zoom plugin, a partner-built Claude plugin in Anthropic's knowledge-work-plugins repository on GitHub, describes its recommended lifecycle for Zoom Video SDK integrations in Flutter in two ways. One is a list of six steps in plain language. The other is a sequence of what the Flutter app calls and handles.

The six steps are to initialize the SDK with `InitConfig`, register event listeners and app state handlers, join the session with a signed token, start audio/video/share flows through helpers, handle participant/session events and quality telemetry, and finally leave the session and run cleanup. From the join onward, the two descriptions each supply details that the other omits.

**Joining.** The step list says that the join uses a signed token. The call sequence gives the method, `joinSession(joinConfig)`.

**Helpers.** The step list mentions starting audio, video and share flows through helpers. The call sequence names one more helper, chat, so a joined app uses audio, video, share and chat helpers.

**Events.** The step list states what the app handles: participant and session events, plus quality telemetry. The call sequence identifies what the app handles in code, the `EventType` callbacks.

**Leaving.** The step list combines leaving and cleanup in step six. The call sequence splits them into two entries, `leaveSession` and then cleanup.

Both descriptions agree on order. The app joins before it uses helpers or handles callbacks, and cleanup runs after `leaveSession` as the final action.